Every question in a board game rules assistant goes out with the full rulebook attached. Players ask dozens of questions a session, replies are slow to begin, and the bill is mostly the same rulebook processed again and again.

Repeated content like this is the case for prompt caching in the Claude API, which caches prompt content and reuses it across requests. It first appeared as a beta feature on August 14, 2024, and became available without a beta header on December 17, 2024. At that release, Anthropic described it as reducing costs by up to 90 percent and latency by up to 80 percent. Those figures were upper bounds, and the price of a cache read differs by model, so the developer should check the rate for the chosen model. To use it, the developer sets a cache breakpoint so the rulebook is cached and reused.